While starting a recipe-scaling assistant, a freelance developer finds different dates in the `anthropic-version` header across old code samples he has saved. He cannot tell which one a new Claude API project ought to send.

The Claude API version history has three entries, each named by a date. `2023-01-01` was the initial release. `2023-06-01` came next and changed the streaming format, among other things. `2026-10-21` is the latest. Anthropic recommends the latest API version whenever possible, so a new project on the Claude API should send:

```
anthropic-version: 2026-10-21
```

His saved samples may need edits beyond the date. Under `2026-10-21`, for example, the Messages API rejects `temperature`, `top_p`, and `top_k` with a 400 error on every model. One platform exception also matters: for Claude models earlier than Claude 4.7 on Amazon Bedrock, developers keep the API version they already use.